On a locked-down Linux server, Kwame starts a Claude Code self-hosted runner (public beta, Team and Enterprise plans), and it quits with `cannot create or write to base directory`.

The base directory holds repository checkouts and per-session working directories. It defaults to `/workspace`, and the runner creates it at startup, which requires write access to that path or its parent. Kwame points `--base-dir`, or `SELF_HOSTED_RUNNER_BASE_DIR`, at a writable location and uses that same value on every runner in the environment:

```bash
claude self-hosted-runner --environment-secret-file /etc/runner/secret --base-dir /srv/claude-work
```

Before v2.1.225, the directory was created when the first session started, so an unusable path failed sessions rather than startup. Windows isn't a supported runner host and has no default; a runner there exits at startup unless the flag or variable is set.